**I'd love to pitch a new notebook to anthropics/claude-cookbooks, and I noticed the repo has a command for reviewing issues. What does it judge a proposal on?**

The review-issue command, `.claude/commands/review-issue.md`, treats an issue that proposes new content or significant additions as a Cookbook Proposal. It tells Claude to thank the proposer and then evaluate the idea against three criteria:

- "Does it focus on Claude API/SDK capabilities directly?"
- "Is it practical with clear educational value?"
- "Is it differentiated from existing content?"

How the proposal fares shapes the drafted reply: a promising one gets expressed interest, and one that isn't a fit gets a polite explanation and a redirect.